A property management startup wrote careful instructions for how Claude should summarize tenant maintenance tickets, yet Claude seldom picks them up. As a workaround, staff type "use the maintenance instructions" into every request.

The instructions are an Agent Skill, and the place to look is the `description` field in the frontmatter of `SKILL.md`. That field is what makes discovery possible: at startup only each Skill's name and description are pre-loaded, and Claude reads the rest when the Skill becomes relevant. A good description is specific, contains key terms, and covers both what the Skill does and the triggers or contexts that call for it.

```yaml
description: Summarizes tenant maintenance tickets and groups them by building. Use when the user mentions repairs, work orders, or maintenance requests.
```